Org Admins and Tenant Admins of Claude for Government Desktop submit support requests on behalf of colleagues who hold other roles. The prioritized path to Anthropic Support is restricted to these two admin roles, so a Claude for Government user with any different role cannot access it directly. Such a user should ask an Org Admin or Tenant Admin to send the request for them.